**Worked example: from a one-line request to a valid outcome event**

An analyst wants a discounted cash flow model for Costco as a spreadsheet, and the developer decides to express this as an outcome in Claude Managed Agents (beta, header `anthropic-beta: managed-agents-2026-04-01`). An outcome is a goal stated to a session through a `user.define_outcome` event. The first draft reads:

```json
{
  "type": "user.define_outcome",
  "description": "Build a DCF model for Costco in .xlsx",
  "max_iterations": 30
}
```

Two things are wrong. The draft has no `rubric`, which is a required field, and it asks for 30 iterations when `max_iterations` tops out at 20. Leaving `max_iterations` out would have been acceptable, since it defaults to 3.

A rubric comes in two forms. Inline text is written `{type: "text", content}`, and a reference to a file is written `{type: "file", file_id}`. The analyst's criteria already exist as a file, so the developer picks the second form and settles on five iterations:

```json
{
  "type": "user.define_outcome",
  "description": "Build a DCF model for Costco in .xlsx",
  "rubric": { "type": "file", "file_id": "file_01..." },
  "max_iterations": 5
}
```

The session echoes the event back with two added fields, `outcome_id` and `processed_at`.

If the send fails instead, the HTTP status narrows down the cause. A 400 `invalid_request_error` says the request was malformed or lacked required parameters, so the event's fields are the first thing to reread. A 404 `not_found_error` says the requested resource doesn't exist, which points to a wrong ID. A 413 `request_too_large` says the request body is over the maximum allowed size.